Three license questions are singled out as contested when deciding whether copyleft obligations are triggered: the AGPL phrase "interacts over a network," the GPL-3.0 term "conveying," and how far LGPL linking reaches. If an analysis depends on a question like these, Claude is instructed to mark it for attorney review and to lay out the factors on each side. This direction comes from `/ip-legal:oss-review`, the open source license compliance skill in the ip-legal plugin of Anthropic's claude-for-legal repository.